`/goal` with no arguments shows the current state of a goal in Claude Code:

```text
/goal
```

For an active goal, the status lists the condition, how long it has been running, how many turns have been evaluated, the current token spend and the most recent reason from the evaluator, the model that checks the condition after each turn. The turn count and the reason appear only after the first evaluation has run.